**My designer chose heading levels by which font size looked nicest, and I filled the image alt text with keywords. Is either a problem for Claude's site audit?**

Both would fail. The on-page checks in the seo-ai-visibility audit checklist, part of Anthropic's Small Business plugin, want exactly one H1 (the top-level heading) that matches what the page is about. H2s and H3s should follow a sensible nesting and not be chosen for how they look. Alt text, the written description attached to an image, should describe the image and not be a keyword list. The same group of checks requires that money pages, the checklist's term, be reachable in two clicks from the homepage, and that the business name, address and phone be consistent across every page.